Getting a Model Context Protocol (MCP) extension to the Stable stage takes two proposals. One accepted proposal brings the extension to Beta, and another carries it from there to Stable. The review and acceptance match what Standards Track proposals for new protocol features receive. The proposal type used for both steps is the Extensions Track Specification Enhancement Proposal (SEP).